**Do I need a fresh environment for every user's session?**

*I worry that reusing one lets sessions trample each other, and I'm unsure whether environments expire anyway.*

One environment can serve them all. In Claude Managed Agents (beta), an environment is the sandbox configuration: you create it once and pass its ID whenever you start a session. It persists until you archive or delete it. In Python:

```python
session = client.beta.sessions.create(
    agent=agent.id,
    environment_id=environment.id,
)
```

Here `agent` and `environment` are objects you created earlier. Run that call many times with the same ID and each session still receives its own sandbox instance, a fresh Linux container in a cloud environment. Sessions do not share filesystem state, so one user's files don't appear in another's sandbox.